Summing a figure across two connected ledgers double-counts, so Anthropic's Small Business plugin forbids it in a month-end close, and also forbids reconciling against both. One ledger, the one holding the books being closed, is identified by asking, is named in the close packet as the source of record, and carries all totals and the reconciliation. The second contributes only unique data, for example a bill register or a missing bank feed. The month-end-prep skill states this as "read both, total from one."